If you access Claude Managed Agents (beta) through a cloud platform, such as Claude Platform on AWS or Claude Models on Google Cloud (Anthropic managed), your self-hosted worker proves its identity with credentials from that platform. The credential they replace is the one scoped to a single environment's work queue: the environment service key, known as `ANTHROPIC_ENVIRONMENT_KEY`.